A department chair at a university notices that his postdocs spend whole afternoons copying results and merging spreadsheets. He asks himself whether his labs are unusually inefficient or whether this is normal across research.

An estimate from Ashu Singhal, co-founder of the biotech R&D platform Benchling, suggests it is widespread. "Up to 25% of scientists' time is spent on capturing and aggregating data," Singhal says in Anthropic's case study on Benchling. "Time that could be spent on actual science." The case study notes that researchers at universities and advanced biopharma companies alike still transcribe results by hand, aggregate data in spreadsheets and check analyses line by line. It describes these as tasks that could be automated with the right AI solution, which is why Benchling embeds AI agents built on Claude in Amazon Bedrock into scientific workflows.